**Archiving and deleting a session**

Archiving a session in Claude Managed Agents (beta) keeps its history and blocks new events. Deleting a session is permanent and removes the record, the events and the sandbox. Neither operation is available while the session is running, so wait for it to go `idle` first. Archiving an agent is a different operation, and it does not stop the sessions of that agent that are running.